No preliminary lookup stands between a Claude Enterprise organization and its full chat list: the Compliance API returns chats organization-wide without one. Most other calls for chats, files and projects are just as direct, since each takes the ID of the resource it acts on. The exception is narrowing the chat list to chosen users. That filter works on user IDs, which a caller first obtains from List organization users.